**We're thinking of trying Claude's centralized management for a few weeks and switching back if our teams don't like it. That's possible, right? And what actually changes when we enroll?**

Switching back isn't possible: enrollment in centralized management can't be undone, so a trial period of that kind won't work. As for what changes, your company gains a parent organization that sits above its Claude Enterprise organizations and its eligible Claude Platform organizations. The parent takes over management of their domains, their single sign-on, their directory sync (SCIM) and related security settings. Note the word "eligible" for Claude Platform organizations, which Anthropic's Claude changelog uses as a condition on which ones come under the parent.